Restarting the OpenShell gateway stops every running sandbox. This matters in the `openshell/` self-hosted sandbox demo of anthropics/claude-quickstarts, where each managed-agent session runs in its own NVIDIA OpenShell sandbox and several debugging fixes end with a gateway restart. The runbook therefore says to restart the gateway when no session is live.